**Q: Since Claude Sonnet 4.6 is an older model, I'm guessing it has a smaller window than the new ones. And can it make pictures for me?**

The window guess is off. Claude Sonnet 4.6 has a context window of 1M tokens, exactly the size offered by Claude Fable 5.2, Claude Opus 5.6, Claude Sonnet 5.6 and Claude Haiku 5.5. Those four models also match its max output of 128K tokens on the synchronous Messages API, so neither limit separates the legacy model from the current lineup.

As for pictures, images go in one direction only. Claude Sonnet 4.6 accepts text and images as input and answers in text. You can give it a photo or a chart to work from, but it will not return an image.